**Telling plaintext, encrypted and failed advice apart**

A consultation through the advisor tool (Claude API, beta) ends in readable text, encrypted output or an error, and the first two depend on which advisor model was asked. Checking the block type cannot separate these outcomes, since all three arrive in an identically typed block. The distinguishing value sits one level down, where the content type is `advisor_result`, `advisor_redacted_result` or `advisor_tool_result_error` respectively. The thing to switch on is therefore `advisor_tool_result.content`, as this Python snippet does for a Messages `response`:

```python
kinds = [
    block.content.type
    for block in response.content
    if block.type == "advisor_tool_result"
]
```